Searching for nonprofits and getting the details of a nonprofit each have a tool named for them in one Claude marketplace plugin. The search tool is called Benevity Nonprofit Search, while the details tool is called Benevity Get Nonprofit Details. Together they are the two tools that come with Benevity, the plugin for Claude that works with Benevity's database of verified nonprofits.